**The five effort levels on Claude Opus 4.7**

Effort is a Claude API setting, sent as `output_config.effort` in the Messages API, that controls how many tokens a model spends on a response. Claude Opus 4.7 offers five levels, and each has a typical job.

At the bottom, `low` is efficient but works best on short, tightly scoped tasks. When a task at this level has several sections, an explicit checklist should go with it. One step up, `medium` serves the average workflow, where the aim is good results at reduced cost. The `high` level covers advanced use cases that still need intelligence weighed against token consumption, and it is often the best balance of quality and token efficiency.

The upper two levels need more thought. Coding and agentic work on Claude Opus 4.7 should begin at `xhigh`, and so should exploratory tasks such as repeated tool calling, detailed web search and knowledge-base search. Token usage there is meaningfully higher than at `high`. The `max` level is held back for frontier problems. Most workloads pay significantly more at `max` for relatively small gains in quality, and some structured-output tasks or less intelligence-sensitive tasks can tip into overthinking.

Claude Opus 4.7 also respects these levels more strictly than Claude Opus 4.6 does. The difference is strongest at `low` and `medium`. At lower levels, Claude Opus 4.7 limits its work to what the prompt asked for and does not volunteer more than was requested.